Generating a review prompt from a commented diff requires each line's file, number and code. A diff review playground keeps these on the line's own HTML element and reads them back:

```javascript
const lineEl = document.querySelector(`[data-line-id="${lineId}"]`);
const file = lineEl.dataset.file;
const lineNum = lineEl.dataset.lineNum;
const content = lineEl.dataset.content;
```

Four attributes carry this metadata: `data-line-id`, `data-file`, `data-line-num` and `data-content`. They are specified by the diff review template of the playground skill in the anthropics/claude-plugins-official repository.